**`upload`, `list` and `delete` on `client.files()` (Anthropic Rust SDK)**

`client.files().upload` takes `FileUploadParams`, calls `POST /v1/files`, and returns `FileMetadata`. `client.files().list` takes `FileListParams`, calls `GET /v1/files`, and returns `Page<FileMetadata>`. `client.files().delete` takes `FileDeleteParams`, calls `DELETE /v1/files/{file_id}`, and returns `DeletedFile`. All three belong to the Anthropic Rust SDK and yield these types once awaited.

```rust
client.files().upload(p).await // p: FileUploadParams -> FileMetadata
client.files().list(p).await   // p: FileListParams -> Page<FileMetadata>
client.files().delete(p).await // p: FileDeleteParams -> DeletedFile
```